Mei, a plugin author, launches Claude Code in a terminal with her working copy passed through `--plugin-dir`. Then `claude plugin list` shows the marketplace install of the same plugin as enabled, and she worries that she is testing the published code.

She is testing her own. An enabled `--plugin-dir`, `--plugin-url`, or `CLAUDE_CODE_PLUGIN_DIRS` plugin silently replaces an installed marketplace plugin with the same manifest name. The marketplace row stays enabled in `claude plugin list` because that row reflects her settings.

For proof, Mei starts Claude Code with `--debug` and reads the log under `~/.claude/debug/`, the only place that records:

```
Plugin "<name>" from --plugin-dir overrides installed version
```

The replacement doesn't happen when the plugin's id appears in managed settings `enabledPlugins`, as `true` or `false`. In that case the managed entry takes precedence.